**Q: I'm reviewing a policy for a tool that inspects and tidies up threads in Claude Managed Agents sessions on Claude Platform on AWS. The author listed `ListSessions` and `ArchiveSession`. Is that right?**

Neither action covers thread routes. All four thread reads are authorized by `GetSession`:

```text
GET /v1/sessions/{id}/threads
GET /v1/sessions/{id}/threads/{id}
GET /v1/sessions/{id}/threads/{id}/events
GET /v1/sessions/{id}/threads/{id}/stream
```

That includes listing the threads, even though it looks like a List operation. For the tidying, `POST /v1/sessions/{id}/threads/{id}/archive` requires `UpdateSession`. `ArchiveSession` belongs to `POST /v1/sessions/{id}/archive`, which targets the session itself rather than one thread in it. The tool's IAM policy should allow `GetSession` and `UpdateSession`. Keep `ListSessions` only if the tool also calls `GET /v1/sessions`.